The "provider not found" branch of the Prior Authorization Review Skill in anthropics/healthcare applies when a provider's NPI, the 10-digit identifier on the request, is not found or is inactive. Claude displays an error and offers three options: provide a corrected NPI and retry validation, continue, or abort the review. If the user continues or verification fails, `provider_verified = False` must be stored. Per the skill's `rubric.md`, a request without a verified provider results in PENDING status with a request for credentialing documentation.